# Screenshot, window or voice? Choosing an input in quick entry

Quick entry, the Claude Desktop feature on Mac for reaching Claude from any app, accepts more than typed text. This guide assumes the default shortcuts and helps you pick the input that suits the moment.

**Take a screenshot when only part of the screen matters.** Reading an article and want to ask about one chart or paragraph? Double-tap Option. A prompt reading "Drag to take a screenshot" appears beside the cursor. Click and drag across the region you want, and the image is attached to your message. This suits research and writing, where you capture something while browsing and ask a question about it.

**Share a window when the whole application is the context.** For code review or debugging, double-tap Option and click the application window itself. Its contents are attached to the message. Add your question or any extra context, then send.

**Dictate when you would rather talk than type.** Brainstorming while pacing the room is the typical case. On macOS 14 or later, with the voice shortcut enabled, press Caps Lock and speak; your words are transcribed in real time. A second press of Caps Lock ends dictation. Read over the transcript and click the arrow to send it to Claude.

**Just type when the question stands alone.** A quick answer that needs no visual context only takes a message in the text box.

Screenshots and window sharing both depend on the macOS Screen recording permission, and dictation depends on Speech recognition.